Six months into a foreclosure case, a retired bus mechanic named Walter is still representing himself. He got through the opening filings, but the case has moved on and he is unsure what he should do now. Advice on how to start a case is no longer useful to him.

Courtroom5, a civil legal guidance plugin that can be added to Claude from the Claude marketplace, has a separate tool for people at his stage. Its name is `next_step_guidance`, and the listing describes it as next-step guidance for users mid-litigation, that is, in the middle of a case already under way. It differs from `case_intake_assessment`, which identifies viable claims and first steps. Like Courtroom5's other two tools, `next_step_guidance` is jurisdiction-aware, and the three cover serious civil matters across all 50 US states.